Running a Zoom meeting bot in a Docker container or in the cloud favors a library that works without a graphical interface. According to the `meeting-sdk/linux` skill in the partner-built Zoom plugin for Claude, one C++ library is tuned for such headless servers, needs no GUI and has ready-made Dockerfiles for both Ubuntu and CentOS: the Zoom Meeting SDK for Linux.